Today's weather and recent news have something in common: both are current information, and a model limited to its training data cannot supply them. This is Claude's default condition when no tools are provided, since the information it was trained on is all it can reach. A developer working with Claude on Amazon Bedrock who needs up-to-date answers therefore has to give the model a route to outside data. That route is tool use, in which the developer's server fetches external information at Claude's request.